**Q: A Claude Code scheduled task of mine reports that some settings weren't accepted. I opened Edit expecting the bad field to be highlighted and saw nothing. Am I missing it?**

You aren't missing anything, because the dialog doesn't mark which setting wasn't accepted. When a cloud scheduled task shows "The last run didn't start because some of its settings weren't accepted." under **History**, go to the task's detail page, open the menu next to its name, select **Edit**, and check each setting yourself, including:

* name
* prompt
* model
* repositories
* environment
* connectors
* triggers

The warning stays until a later run starts, and it clears at that point.